**Must I filter junk out of the Get Bundle Plugins response before writing it back to a Claude Tag Bundle?**

No filtering is needed. In the Claude Tag API (beta, Claude Enterprise only), Get Bundle Plugins returns everything the Bundle holds in one unpaginated response, and every entry can go back unchanged in an update. Expect some odd ones: plugins hidden from members after they were added, entries stored through claude.ai that aren't plugin IDs, and plugins that no longer load because they were deleted, withheld by content scanning, or hidden along with their marketplace. The response doesn't tell you which plugins load, so being listed is not evidence that a plugin works.